**Using an Atlas key from TypeScript with Voyage AI**

Suppose you created a model API key in MongoDB Atlas, the credential for accessing Voyage AI embedding models, and want to call those models from TypeScript. Voyage AI's official TypeScript client works with such a key once it is pointed at `https://ai.mongodb.com/v1`. The client setting that takes this URL is named `environment`. A Claude Platform developer meets this configuration step when choosing Voyage AI by MongoDB as an embeddings provider, since Anthropic offers no embedding model.